**Telling which limit cut a response short**

Two kinds of size limit can end a response in the beta Claude Messages API. One concerns generation: the response hits the cap given in the request's `max_tokens` parameter, or hits the model's own maximum. The other concerns the context window, which the model can fill. Each limit has its own `stop_reason`. Running into the request cap or the model maximum is reported as `"max_tokens"`, and running into the context window limit is reported as `"model_context_window_exceeded"`.